An operations manager at a property firm, who writes his own small scripts, can log in to the meeting service without trouble. Yet when his script tries to change a meeting that a colleague set up, the call fails. He is about to start rewriting URLs.

The REST API runbook in the partner-built Zoom plugin, part of Anthropic's knowledge-work-plugins repository, suggests a different order. If authentication works but a Zoom API operation fails, it advises checking scope and resource ownership before debugging the endpoint.

That gives him two questions. Scope concerns permissions: does his token contain the scopes required for this operation? Ownership concerns the resource: who owns the meeting he is trying to change? His colleague created it, so the second question deserves a close look. Endpoint debugging comes after both checks.